A homebrewing supply shop runs a fermentation advisor on `claude-opus-5-5`. When a request is refused, its Python backend resends the question to `claude-opus-4-8` with the token that came back in the refusal. Once in a while that resend fails with a 400 error, and the customer is left with an empty chat bubble.

The token belongs to fallback credit, a Claude API beta (header `fallback-credit-2026-07-01`) that bills a retry on another model at cache read prices. Most retries redeem it the first time, so a rejection is the exception. The recommended recovery is to send progressively simpler retries until the customer has an answer: continue the partial response, resend the original request with the token, then resend it without the token. The tokenless step is dropped when server tools ran during the refused request, because it would run them a second time.